`config.inference.baseUrl` is a field in the Claude Desktop configuration document that the Admin API replaces through `https://api.anthropic.com/v1/organizations/desktop_config`. Its value must not have credentials embedded in the URL. A write that breaks this rule is refused with status `400`, the server stores nothing from it, and the error message reads:

```
config.inference.baseUrl: must not embed credentials in the URL
```

Take the credentials out of the URL before sending the document again.